**`acceptEdits` mode, auto mode, and writes that resolve outside the working directories**

The `acceptEdits` permission mode in Claude Code doesn't auto-approve a write that passes through a symlink when the requested path is inside the working directories and the file it resolves to isn't. Auto mode, where a classifier normally reviews actions in place of the user, also treats this write specially: the user is prompted and the classifier doesn't decide, unless an allow rule approves the write. The prompt names the path that the write resolves to.